Ruling on paused tool calls and executing custom tools are both jobs for application code when a Rust program streams Claude Managed Agents (beta) events over SSE. A tool's input arrives as a `serde_json::Value`, which is why the `serde_json` crate must be added. The developer supplies two functions taking the tool name and that input: `approve` for the decision and `run_custom_tool` for the execution.

```bash
cargo add serde_json
```